From 5 customers to 50 in six months: that 10x expansion is the headline growth figure in an Anthropic case study about a cloud cost platform that uses Claude. The customer base included government agencies, public companies and enterprises. The company behind the number is Pelanor, a small European software firm whose FinOps product lets customers discuss their cloud spending with Claude in natural language.